Account setup for Claude Platform on AWS includes three behaviors that look like faults but are expected. First, the **Sign-up in progress** banner stays static, with no progress bar, for the few minutes that AWS needs to provision the account. Second, a "Not found" message might flash during the sign-in redirect, and you can dismiss it. Third, the Usage page in the Claude Console can remain empty for a few minutes after your first API call.